Tomasz is an Owner at a retailer with dozens of Slack workspaces under one Enterprise Grid. Two were connected to Claude separately during an early pilot. He wants to wind everything down and assumes one action covers them all.

With Claude Tag, which runs Claude in Slack, disconnecting the Grid covers only workspaces without their own workspace pairing. There, Claude stops responding and Anthropic deletes what a workspace disconnect deletes (sessions, transcripts, memory, channel routines and artifacts, scopes, and members' account links), plus the app's installation credentials for those workspaces.

The two individually paired workspaces stay connected and keep their data until Tomasz disconnects each in Claude admin settings. Until all of them are disconnected, some data from the rest of the Grid can stay too, such as members' account links and the sessions, memory, and routines in channels shared across the Grid's workspaces.